**Canvas API and Raw Data Pipe in the Zoom Video SDK**

The Canvas API and the Raw Data Pipe are the two distinct ways the Zoom Video SDK renders video, as described by the Windows Video SDK concept page of the partner-built Zoom plugin in Anthropic's knowledge-work-plugins GitHub repository. The Canvas API is SDK-rendered: the SDK draws video into your HWND, the Windows window handle. The Raw Data Pipe is self-rendered: your code receives YUV420 frames and displays them itself. The plugin notes that picking one or the other affects quality, performance and capabilities.